**Lab exercise: your first server tool call with the Claude Python SDK**

Goal: run web search on the Claude API and see how little execution code it takes. Web search belongs to the server tools, which Anthropic runs. What you learn here carries over to web fetch and the others, since they have the same mechanics in common: `server_tool_use` blocks, `pause_turn` continuation, mixed server and client tool turns, Zero Data Retention (ZDR) eligibility, and domain filtering.

```python
import anthropic

client = anthropic.Anthropic()
question = {"role": "user", "content": "Find recent news on reusable rockets"}
tools = [{"type": "web_search_20250305", "name": "web_search", "max_uses": 10}]

response = client.messages.create(
    model="claude-opus-5-6",
    max_tokens=4096,
    messages=[question],
    tools=tools,
)

if response.stop_reason == "pause_turn":
    response = client.messages.create(
        model="claude-opus-5-6",
        max_tokens=4096,
        messages=[question, {"role": "assistant", "content": response.content}],
        tools=tools,
    )

print(response)
```

**Step 1: read the output.** When a search runs, you see a `server_tool_use` block followed by a `web_search_tool_result` block, paired by `tool_use_id`. The script sends no `tool_result`, because the API did the work internally. Had Claude called a client tool (one your code runs) at the same time, the search result would wait until you returned the client results.

**Step 2: study the `if` branch.** `pause_turn` means the API paused a long-running turn. The second call repeats the question and adds the paused content as an `assistant` message. It handles one pause only; production code loops, with a cap, because the continuation can pause again.

**Step 3: explain why `tools` appears twice.** The paused content can end with a search that has not run yet. A continuation lacking that tool gets a validation error.